**The app's Console page as a checklist**

A Linked billing app's page in the Claude Console (Linked billing is in beta) shows whether setup is complete. Confirm these points:

- No warning says that the app can't authenticate.
- **Client authentication** lists the identity provider and its **Expected audience**.
- That tab also lists the operator service account and the default workspace.
- **Permissions** has `billing:attribution` turned on under **Billing**.
- **Permissions** has **Offline access** turned on, if you chose refresh tokens.